**Decision guide: which MCP Infrastructure Working Group deliverable covers a request?**

The Infrastructure Working Group of the Model Context Protocol (MCP) project lists eight initial deliverables in its charter. They describe work that the group has planned, so a match below means that the need is on the group's list, not that a finished tool exists.

| The need | The initial deliverable that covers it |
| - | - |
| A working group lead wants to bring a contributor into the organization. | Letting authorized leads of MCP working groups invite contributors and manage access for their own groups |
| A person needs an account, an email address, or a permission. | Improving account, email, and permission provisioning |
| One of MCP's planning, voting, or meeting services falls short. | Improving those three services |
| Meetings are being arranged by hand. | Automating meeting setup, calendars, agendas, and notifications |
| Important events should be announced in chat. | Adding Discord notifications and MCP bridge support for important events |
| An approved group needs its resources, or a repository needs routine administration. | Automating group setup and routine repository administration |
| A project service needs hosting, deployment, or DNS. | Providing shared workflows for hosting, deployment, DNS, and supporting resources |
| Nobody is sure what exists or who owns it. | Documenting existing infrastructure, its owners, and remaining manual tasks |

Two limits apply when reading the table. The invitation deliverable is for authorized leads, and the access that they manage is that of their own groups. Infrastructure for individuals, companies, or third-party MCP deployments is outside the group's scope, so hosting for a company's own MCP server matches none of the rows.